**Query limits on Claude Data live sharing**

Live sharing, the Claude Data beta that shows people in your organization a dashboard's results from your connections, covers only the exact queries that dashboard needs. A query is what Claude writes and runs against the data source to fill a chart. Those queries can't change without an editor's approval. Within that limit, viewers still see the results on your access even if they can't reach the source themselves. The beta is on by default for Team plans and off by default for Enterprise plans.